A restock notice, a discount, a seasonal campaign, an ecommerce sale, a product launch or a product announcement all call for promotional email. The Claude marketplace plugin Email Design & Copy - Automations.app has a skill for these cases that outputs branded HTML, described in its listing as having accurate offers, product imagery and clear calls to action. The skill is named `design-promo-email`.